**Q: So in Anthropic's `anthropics/healthcare` fraud-detection skill, the actual detection involves no LLM at all?**

Right: the deterministic sweep makes zero model calls. It runs all the detectors and takes three arguments, which are the claims database, the quarter of the rule set (for example `2026q3`) and the line of business (`medicare` or `medicaid`):

```
scripts/screen.js <corpus.duckdb> <quarter> <lob>
```

Each detector is one deterministic module named `scripts/dNN-*.js`, and all of them share the same Finding shape. `scripts/pipeline.js` ties the work together in the sequence run → gate → roll up → rank → `referrals.json`. The gate, `scripts/gate.js`, recomputes every cited number. The model enters in the later Adjudicate and Synthesize stages.